A leaked Claude API key or a runaway script can drive usage well past what an organization expected. For Claude API organizations with custom rate limits, the recommended protection comes from two Claude Console settings. The Rate limits page, at platform.claude.com/usage/limits, is where workspace rate limits are configured. The Billing page, at platform.claude.com/settings/billing, is where spend limits are configured.